**Q: Nutrient PDF Editor: how many tools, and which ones open a file or deal with the view?**

The Nutrient PDF Editor plugin in the Claude marketplace provides 16 tools. Four of them concern opening and closing documents and the view state:

- `open_document`
- `close_document`
- `get_view_state`
- `set_view_state`

The first pair opens and closes a document. The second pair gets and sets the view state. The plugin's listing says the PDF is shown in the Nutrient Web Viewer, which renders inside the conversation so that the user and Claude share the same view. The other 12 tools cover searching and reading the PDF, annotations and form fields.